**`items.tools.custom.input_schema`**

`input_schema` is a read-only attribute of a custom tool in the `anthropic_beta_agents` data source of the Anthropic Terraform provider, which is in public beta. Its type is String, and its description reads "JSON Schema for custom tool input parameters." It sits beside `name`, `description` and `permission_policy` in the `items.tools.custom` block.

```
items.tools.custom.input_schema  (String, read-only)
```